Querying millions of rows per second is the task that data engineers, developers and AI agents bring to ClickHouse Cloud, as the product's Claude Marketplace listing describes it. That rate and that set of users are the listing's own statements. The service they refer to is a fully managed analytical database that the marketplace tags "Powered by Claude".